**I'm new to using Claude with design software. What could I actually do with it in Affinity day to day?**

The Claude marketplace listing for the Affinity MCP server, the connector between Claude and the Affinity by Canva desktop app, names three key capabilities. First, it automates repetitive tasks, and the examples given are naming layers and batch image edits. Second, it lets you build new tools and workflows with custom dialogs directly in Affinity. Third, it lets you save your favourite workflows as reusable scripts in Affinity's Scripting panel, so a workflow you build once is available again when you need it. The server is only active while both Claude desktop and Affinity are running.